**I run a small cooking channel and I'm curious who's actually watching and how they find me. Can the Windsor.ai plugin in Claude tell me that, or is it just view counts?**

It goes well past view counts. Windsor.ai for YouTube & Video breaks a YouTube channel's audience down along five dimensions: age, gender, country, device and subscribed status, meaning whether viewers are subscribed. For how people arrive, the plugin shows traffic sources together with the YouTube search terms behind them. For a cooking channel, that lets you look at both who the viewers are and which searches brought them to your videos, all from within Claude.